**Q: When exactly can other requests start using a Claude prompt cache entry? I'm designing a fan-out job that asks many questions about one contract.**

A: An entry can be read only once the first response has started. Sending the first request is not enough, so calls launched at the same moment as the first one can't count on a cache hit for the shared contract text.

Structure the job in two stages on the Claude Messages API. Send one request with the contract marked for caching through `cache_control`, wait for that first response, and then release the remaining questions in parallel. Those later requests can read the cached prefix, which appears in their usage as `cache_read_input_tokens`.